"Could we host the safety records ourselves and still let Anthropic look at whatever gets flagged?" The question comes from the lead developer of a warehouse shift-scheduling assistant, who wants Claude's most capable models and has room in the company's cloud account but nobody assigned to reviews.

Hosting those records is the reason to pick Enterprise Frontier Safeguards (EFS), a beta form of Zero Data Retention for eligible organizations. It suits a team that wants the most capable Claude models and needs its Sealed Safety Data (encrypted prompts, responses and model reasoning) to stay in its own cloud account.

The split she proposes isn't offered, though. EFS comes with two parts together: customer-owned storage, and review of Safety Cases by the organization's own people. Safety Cases are the flagged cases that automated safety monitoring finds. Choosing EFS therefore means providing a bucket and also staffing the review.